**I assumed Claude always has to ask before touching QuickBooks, especially for sending or deleting things. Is that guaranteed?**

That isn't guaranteed; it depends on your choices. In Intuit QuickBooks in Claude, Claude can make changes without asking you each time if you do any of these:

- Select "Always allow."
- Select "Allow for all scheduled runs."
- Use Auto or Skip mode.

"Always allow" is also offered for actions that send or delete items, so those aren't an exception. On Team and Enterprise plans, Owners and Primary Owners can limit it. When Claude asks for approval is set per tool in your connector settings, and changes are logged.